**The agents-per-host formula**

The agents-per-host formula sizes machines that run the Claude Agent SDK:

```text
agents per host = (host RAM - overhead) / (per-session RAM ceiling)
```

RAM is the limiting quantity because each session runs in its own `claude` CLI subprocess, so a host supports only as many concurrent sessions as its memory can hold. To obtain the per-session RAM ceiling, run a representative session to your target length under your expected tool load and record its peak RSS (resident set size).